The author of an Agent Skill might reason that Claude can generate whatever code a task needs, so nothing has to be shipped with the Skill. Generating code takes time and places that code in the context window, however. A script written in advance avoids both costs, is more reliable than generated code, and keeps behavior consistent from one use to the next. Those gains in reliability, tokens, time and consistency are the reasons to bundle utility scripts.